**Reviewing a PR that adds Claude user profile IDs on Bedrock and Google Cloud. What has to be true before I approve?**

Check two things, which apply to both Amazon Bedrock and Claude Models on Google Cloud (Google managed).

1. Where the ID comes from. A user profile represents an end customer, and every ID the code sends must belong to a profile you created.
2. Where the request comes from. Any request carrying an ID must be sent from an AWS account or Google Cloud project that you linked to the Anthropic organization that creates your user profiles.

A green test run doesn't settle the first point, because a successful response on these platforms doesn't confirm that the ID matches one of your profiles. Trace the ID back to your own records, and compare the deploy target with your linked accounts and projects.